A developer who wants a quick way from application output to a session's trace in Claude Managed Agents (beta) can print a URL as soon as the session is created. Two parts of that URL vary. The final segment is the session's ID. The segment after `workspaces/` is `default` for a key in the Default workspace, and the workspace ID for a key that belongs anywhere else. In C#, with `session` as the created session:

```csharp
// Swap "default" for your workspace ID when the key is outside the Default workspace.
Console.WriteLine($"Trace: https://platform.claude.com/workspaces/default/agents/sessions/{session.ID}");
```